Now and then the lane-reservation server at a bowling-alley chain accepts a request and never answers. The developer's workaround is to watch the worker and restart it whenever a booking task stops moving.

The worker is a self-hosted Claude Managed Agents (beta) process in Python that relays the agent's custom tool calls to an internal Model Context Protocol (MCP) server. A read timeout on the MCP client deals with the hang directly. Pass `read_timeout_seconds` to `ClientSession` as a `timedelta`:

```python
from datetime import timedelta
from mcp import ClientSession

ClientSession(read, write, read_timeout_seconds=timedelta(seconds=60))
```

Here `read` and `write` come from `streamable_http_client(MCP_SERVER_URL)`. With the timeout set, a hung call turns into an error result that the model can react to, and the failure is faster and clearer than a stalled call.